**Organization settings > Members on Claude Enterprise**

Organization settings > Members is the page where a member's seat type is reassigned on a Claude Enterprise plan. Admins and above can make this change. Reassigning a seat type is a separate permission from purchasing seats, which among the built-in roles belongs only to Owners and Primary Owners, so an Admin can reassign seat types without being able to buy new seats.